**Order of creation for the Agent Proxy's Service**

The Kubernetes Service for Claude Code's self-hosted Agent Proxy (public beta) should be created before the other pieces when its IP address will go into the proxy's listener certificate or into the hosts entries on runners. After applying the manifests, note the Service's cluster IP. Keep the Service in place from then on, because a newly created Service can receive a different address from the one already written into the certificate or hosts entries.